The `schemars` feature of the `anthropic` crate is part of the setup for typed structured outputs in the Anthropic Rust SDK, where a Rust type defines the JSON that Claude returns. One Cargo command adds the three crates `anthropic`, `schemars` and `serde`, and it switches on two features: `anthropic/schemars` and `serde/derive`.

```bash
cargo add anthropic schemars serde --features anthropic/schemars,serde/derive
```

A struct in the project then derives `Deserialize` and `JsonSchema` and is named in `client.messages().parse()`.